**`CLAUDE_CODE_DISABLE_1M_CONTEXT`**

`CLAUDE_CODE_DISABLE_1M_CONTEXT` holds Claude Code sessions to a 200K context through auto-compaction. Claude Code 2.1.223 (August 6, 2026) widened its reach: it was changed to apply to every Claude model with a native 1M context window, where before it applied only to a fixed list of models. The same release added a startup warning that appears when auto-compaction isn't holding the session to 200K.